A developer hosts a Claude-powered moderator's helper for online hobby communities. To keep communities apart, he fills `metadata.user_id` with each community's short name on every Claude API request, and he assumes that this label walls one community off from the next.

It falls short of that. On a platform without user profiles, the free-text `metadata.user_id` value is the most that distinguishes end customers' requests, and all of them still arrive under his organization. Since Anthropic's automated safety classifiers run over that traffic, an enforcement action triggered by one community can apply to the whole organization.

The fitting tool is a Claude Platform user profile, a record representing one end customer. He creates one per community with `POST /v1/user_profiles`, keeps the `uprof_` ID that Anthropic returns, and sends it on that community's requests. A restriction or ban can then apply to that single profile.